A repeated 404 from the Compliance API's Security posture endpoint, for an organization that earlier returned a 200, needs a person's attention once. After several runs in a row with the 404, ask someone who can access the Security posture page whether the page was turned off for that organization. If it was not, contact your Anthropic representative. The organization might have been deleted; alternatively your access, Security posture, or the endpoint might have ended for it.